After a scare about impersonation, a support team lead proposes demanding a photo ID from everyone who asks for a copy of their data. A colleague thinks a matching email address should always be enough. Neither is sure where the line belongs.

The dsar-response skill in Anthropic's privacy-legal plugin (from the claude-for-legal repository) answers with one instruction for Data Subject Access Requests (DSARs): "Calibrate to risk." It gives a cost on each side. Over-verifying turns the DSAR process into a barrier, which is a bad look with regulators. Under-verifying risks handing someone else's data to a fraudster. In practice the check scales with the request: an email on file is usually sufficient for low-risk requests, while high-value accounts or deletion requests call for a challenge question, phone verification or an ID document.